**DATE_SUB, DATEADD and INTERVAL for subtracting a day**

`DATE_SUB` is the function that BigQuery, MySQL and Databricks/Spark SQL use to subtract a day from a date, as listed in the SQL dialect reference of the data-context-extractor skill (data plugin, Anthropic's knowledge-work-plugins repository). BigQuery and MySQL pass it an interval, while Databricks passes a plain number. Snowflake calls `DATEADD` with a negative amount, and PostgreSQL/Redshift subtracts a quoted interval with the minus operator.

```
BigQuery, MySQL:       DATE_SUB(date_col, INTERVAL 1 DAY)
Databricks/Spark SQL:  DATE_SUB(date_col, 1)
Snowflake:             DATEADD(DAY, -1, date_col)
PostgreSQL/Redshift:   date_col - INTERVAL '1 day'
```